Finding out what a site's users are doing, and why they do it, without leaving Claude is the purpose stated for one plugin in the Claude marketplace. A person asks Claude about their analytics in plain natural language. That plugin is Contentsquare, and the promise of quick understanding is Contentsquare's own listing copy on claude.com.